**Ran the Claude Code subcommand for user profiles and approved the plan, yet our Claude API requests still have no profile IDs. Broken?**

That's the expected state until you flip a switch. Code added by the `user-profiles` subcommand doesn't send user profile IDs, the per-customer identifiers on your requests, until you turn on a setting. The subcommand names that setting in its final report.

The subcommand is part of the Claude API skill bundled with Claude Code. The full sequence is to run `claude update`, open Claude Code in the repository that builds your requests, and enter:

```text
/claude-api user-profiles
```

It edits your code only after you approve its plan, and it asks before sending API requests to test the changes. Have an engineer review the new code as well.